**Q: I've got my verdict server for Claude's Inference hooks running on my laptop. Can I just expose it with ngrok for a quick test?**

No. Anthropic's network policy blocks reverse-tunnel hosts, meaning ngrok and similar tunnel services, so they aren't supported for Inference hooks, even for testing. Host the AI security server (the service that returns allow or deny verdicts for your Claude Enterprise organization) on a domain you control. Its endpoint has to meet these conditions:

- It is an `https://` URL on port 443.
- The host is publicly routable.
- The URL is reachable without redirects.